**A planning conversation: can prompt work start before the model is picked?**

Two engineers are migrating a Claude-powered app from an older model and prompt to a current model, with an eval for quality and lower cost as the goal.

**Priya:** The model choice is still open. I could start hillclimbing the prompt now, editing and re-scoring it in a loop, and we carry the winner over.

**Tomas:** That climb would be wasted. Prompt wins don't transfer across models, so the loop runs only once the model is frozen.

**Priya:** A good prompt should help any model a little.

**Tomas:** The measurements say otherwise. Gains of +30 points on one model family and +15 on another each held only for the model they were tuned on. One newer model had a failure mode that prompting couldn't address at all.

**Priya:** Then I wait for the freeze. If we later lower the effort setting, does my winning prompt still count?

**Tomas:** Not automatically. You will have selected it at the earlier effort point, and the direct interaction between prompt and effort is unmeasured. A prompt tuned while the model thinks at length may not hold when effort drops.

**Priya:** How do we cover that risk?

**Tomas:** With the joint confirm at the end. After your climb, and after the re-probe if it promotes a cheaper model-and-effort pairing, we re-sample effort around the chosen point at n>=3. It is pre-registered, it tests model, prompt and effort as one configuration, and it uses held-out cases if we have any.

**Priya:** And my per-round scores?

**Tomas:** They are selection scores. The confirm's result is the number we report.